**Q: I'm new to SQLite. How do I get the tables and their columns out in Python so I can index them for a Claude text-to-SQL tool?**

Two statements do it. The Claude Cookbook's Text to SQL guide (September 23, 2024) first queries `sqlite_master` for the table names, then runs `PRAGMA table_info(<table>)` on each one. In each row that the pragma returns, `col[1]` is the column name and `col[2]` is the column type.

```python
import sqlite3

DATABASE_PATH = "data/data.db"

with sqlite3.connect(DATABASE_PATH) as conn:
    cursor = conn.cursor()
    cursor.execute("SELECT name FROM sqlite_master WHERE type='table';")
    for table in cursor.fetchall():
        for col in cursor.execute(f"PRAGMA table_info({table[0]})").fetchall():
            print(table[0], col[1], col[2])
```

The guide turns these values into one entry per column for Retrieval Augmented Generation (RAG), which retrieves only the relevant columns for Claude's prompt.